**Q: Before the Claude-powered layer, did MagicSchool just have no screening of student messages at all?**

It did have screening. MagicSchool, a K-12 AI platform, used off-the-shelf third-party systems to help flag student messages. Keanon O'Keefe, its Senior Product Manager for AI Trust, Safety, and Quality, said the limits showed as the company grew and reviewed more message threads. By his account, the systems did not always handle context appropriately and were not able to specialize to MagicSchool's specific educational use cases. The team found itself fighting false positives (harmless messages that get flagged) and false negatives (concerning messages that get missed) across various categories.